Deleting a whole settings object is the wrong fix when a Claude API cache warm-up (a request with `max_tokens: 0`, sent to write the prompt cache early) fails because it specifies an output format. The effort level lives in the same object, and it is rendered into the prompt, so a warm-up with a different effort can write an entry that live requests never hit. Keep the effort at the value that real traffic uses, for example in Python:

```python
output_config={"effort": "high"}
```

Remove only the field that triggers `invalid_request_error`, which is `output_config.format`.